# Dividing the work: server administrators and application developers on self-hosted Claude Managed Agents

After installation, a self-hosted Claude Managed Agents server has five features switched off, and each one waits for a server setting. Developers list the features that their application uses, and administrators enable them before any of its agents are created. The table shows what a developer sees when that handoff is missed.

| Feature left off | What the developer runs into |
| --- | --- |
| MCP servers | An agent that names an MCP server can't be saved. |
| Git repositories | A session with a `github_repository` resource can't be created. |
| Environment variable credentials | An `environment_variable` credential can't be created. |
| Web tools | An agent that names a web tool and leaves it on can't be saved. |
| Files API | Files can't be uploaded. |

Every row describes a blocked operation that the developer will notice. Web tools have a second case that produces no signal: an agent using the default toolset is accepted and then runs with no web tools, and no error is reported. Developers should therefore request web tools explicitly instead of waiting for a failure. Administrators should also check the server's inference provider, since web tools and fast mode both depend on it.

The Files API needs a longer conversation, because enabling it makes uploads possible without removing every limit. Clients still have no way to download what was uploaded. Workers that the team starts itself receive no files. On Kubernetes, the administrator has one more step: sandboxes get files only after copying is turned on as well.